**Q: My understanding is that Thomson Reuters gives its own staff Claude, apart from whatever it sells to customers. Is that right?**

Yes. Internally, Thomson Reuters added Claude Enterprise as a core AI capability for its teams. More recently, at the time of Anthropic's interview with CTO Joel Hron, the company had begun piloting Cowork, the Anthropic product that gives Claude access to local files and lets it complete tasks autonomously. The pilot's purpose was to explore how agentic AI can support everyday enterprise workflows across documents, spreadsheets and internal processes. The two were at different stages: Claude Enterprise was an adopted core capability, while Cowork was still being piloted.